The `scope` field of the local Microsoft 365 connector's `managedMcpServers` entry replaces the default permissions with a list of the administrator's choosing. It is labeled **Access** in the admin console and in Claude Desktop's in-app configuration window. The connector requests exactly the listed scopes, along with `User.Read` and `offline_access`, which are always included. An administrator adding optional read scopes or write scopes must therefore also list any standard scopes to keep. Every listed scope needs consent on the app registration too, and the two lists should stay in sync.